A newly hired general counsel at a software company is the only lawyer in the building. She wants to hear how lawyers in the same position at other companies think about their work, and she would like to reach that perspective from inside Claude.

Lloyd is aimed at this need. It is a plugin by The L Suite, listed in the Claude marketplace, and it provides insights from in-house counsel, meaning lawyers who work inside a company rather than at an outside firm. One condition decides whether she can use it: Lloyd is for members of The L Suite only. If she belongs to that community, the marketplace page at https://claude.com/marketplace/plugins/lloyd has an "Add to Claude" link. A lawyer who is not a member of The L Suite falls outside the plugin's stated audience.